Knowing whether any background session needs input, without leaving the current Claude Code conversation, became possible in v2.1.205, when a regular `claude` session started showing a count like `← 2 agents`. Users on third-party providers saw only `← for agents` at first, and v2.1.210 extended the number to all providers. This indicator is the prompt footer's `←` hint, and it relates to the research-preview agent view feature.